**My understanding is that a Zoom App loads in a browser built into Zoom and talks to the meeting through a Zoom package. Have I got that right?**

Yes. The `zoom-apps-sdk` skill of the partner-built Zoom plugin, in Anthropic's knowledge-work-plugins repository on GitHub, explains that a Zoom App built with the Zoom Apps SDK runs in Zoom's embedded browser. Its interaction with the meeting goes through `@zoom/appssdk` capabilities. A Zoom App is a web app that lives inside the Zoom client, for example as an in-meeting panel. That differs from the Meeting SDK, where your own website or desktop app hosts the meeting UI outside the Zoom client.